**Choosing `legacy`, `auto`, or `modern` in the MCP Inspector**

`legacy`, `auto`, and `modern` are the three protocol era values that the MCP (Model Context Protocol) Inspector can be told to negotiate. A server file may hold this choice as `protocolEra`. Overriding the file's value from the command line is possible in the CLI and TUI clients, whereas the web client permits the option only with an ad-hoc target (a server named directly, without a file). The option is `--protocol-era <era>`.